Web search in Claude Code works on one of the two AWS options: Claude Platform on AWS has it and Amazon Bedrock does not. The same split holds for the Advisor, which needs Claude Code v2.1.300 or later on Claude Platform on AWS and, being deprecated, turns off starting in January 2027. Choosing Claude Platform on AWS still means going without GitHub Actions, fast mode, Channels, `/import`, `/design-sync`, server-managed settings, the analytics dashboard, and anything that needs a claude.ai subscription sign-in.